Finance reports that need one figure per day, or dashboards that need one per hour or minute, can have the beta Usage and Cost Analytics API on Claude Platform do the slicing. The slices follow UTC, and each row's start and end fields become the edges of its slice. Empty slices are omitted from the response, and an absent recent slice may only mean the data is still on its way. The optional setting behind this is `time_bucket_width`:

```text
time_bucket_width=1h
```

Use `1m` for minutes and `1d` for days.